Ownership through an Enterprise Grid (Slack's group of workspaces under one company) works as follows in the beta Claude Tag API, which only Claude Enterprise organizations can use. While your organization's connection to the Grid is active, you own every workspace in it that no other organization has connected. A workspace is set up once Claude Tag holds a settings record for it, and from then on it's treated like any other. Until then, `404` is the result of filtering List Slack Workspaces by its Slack ID, listing its channels, or looking up a channel in it that isn't set up.